Binder Gauntlet's back-tests page leaves several proteins out of every developability reference range because they are not size-matched, while noting that a reviewer may want them as context. The exclusions are the full heavy and light chains of atezolizumab and durvalumab, the full 340-residue taldefgrobep alfa chain, half of which is an antibody constant region, and obligate-oligomer subunits such as designed nanoparticle components. For those subunits, the free surface is an assembly interface.